**Q: My MCP client already handles RFC 8414 metadata. OpenID Connect Discovery is just a nice-to-have, right?**

Not for a client. The Model Context Protocol (MCP) authorization specification, version 2026-07-28, sets different bars for the two sides. An MCP authorization server, which issues access tokens, MUST provide at least one of two discovery mechanisms: OAuth 2.0 Authorization Server Metadata (RFC 8414) or OpenID Connect Discovery 1.0. An MCP client MUST support both, so that it can obtain the information required to interact with the authorization server. A conforming authorization server may offer only OpenID Connect Discovery 1.0, so add it to your client alongside RFC 8414.